**Evaluating latency pressure and latency budget arms**

Latency pressure (one sentence saying that time matters) and a latency budget (a target on the shared clock line) are the two speed incentives for a lead-and-helpers Claude team in the Claude Cookbook notebook "Multi-agent teams under latency pressure and budgets", which defaults to `claude-fable-5-1`. Before acting on whichever arm is faster, check that its answers are still good enough for your task. To measure the effect, run each arm several times on your own task and compare wall-clock times.